Tax season is over, and Lena, a bookkeeper, won't need Claude to reach her document service until next year. She turned off its toggle in the message box, then learned that Claude remains signed in to the service on her account. She wants it properly signed out, with an easy way back.

The action she needs is **Disconnect**. The link between Claude and the document service is a connector, and it has its own page. Lena goes to claude.ai/customize/connectors/yours, selects the connector, and then selects **Disconnect**, which appears on the page itself or in its three-dot menu. That signs Claude out of the service.

Afterward the connector's page displays **Connect**. When the next season starts, she selects it and signs in again. This differs from **Remove**, which takes the connector off her account.